**Allowed network hosts left empty**

**Allowed network hosts**, the egress allowlist on the Claude for Government Config page, causes package installs and page fetches to fail when it is empty or unset. This affects the tools it governs: Cowork shell commands, sandboxed Code session commands on macOS and Linux, and web fetch in Chat and Cowork. Claude Desktop versions earlier than 2.37337.0 have an exception. Those tools can still reach the Claude for Government service address, plus the collector's host if a **Telemetry endpoint** is set on the Config page.